# Briefing: what you set and what you read on `anthropic_beta_bedrock_memory`

**Subject.** `anthropic_beta_bedrock_memory` is a resource in the Anthropic Terraform provider, a public beta in which breaking changes may occur. It manages a memory, which is a text document at a path inside a memory store.

**Values you must set.** A configuration supplies three strings: `content`, `memory_store_id` and `path`. The store ID deserves care. It has the form `memstore_...`, identifies the memory store in which the memory is created, and cannot be updated in place. A new value makes Terraform destroy the resource and create it again.

**Values you may set.** The optional arguments are `betas` and `precondition`.

**One name, three roles.** `content_sha256` appears at several levels of the schema:

- At the top level it is read-only: the 64-character lowercase hex SHA-256 digest of the UTF-8 `content` bytes.
- Directly under `precondition` it is a required nested attribute.
- Within `precondition.content_sha256` it is an optional string giving the hash that the stored memory is expected to have, as 64 lowercase hexadecimal characters. This value typically comes from a prior read or list call.

Since the server does not normalize content, a client can calculate the digest itself, then use it to check for staleness or as the precondition value on an update.

**Timestamps you read.** `created_at` and `updated_at` are read-only RFC 3339 values for creation and last change. The author of the last change is found in `created_by` on the memory version that the read-only `memory_version_id` attribute references.